**A mouse-only driver runs unattended by default**

Consider a driver that implements screenshots and clicks but none of the keyboard tools (`type`, `key`, `hold_key`), built on the Claude SDK computer toolset (beta, Python and TypeScript). Every tool it implements is on by default, and with no approval function each click is executed without a person seeing a prompt, since the SDK asks no one. To put a decision in front of those calls, pass a `confirm` callable. The SDK then runs whichever calls that callable approves.